Input validation is a recommended practice for tool functions, which are Python functions that Claude can call from an application built with the Claude API. The function checks that its required parameters are neither empty nor invalid, and it raises an error when one of them is. In a tool with a `date_format` parameter, the check looks like this:

```python
if not date_format:
    raise ValueError("date_format cannot be empty")
```